**When `Stop` hooks fire in Claude Code**

`Stop` hooks fire whenever Claude finishes responding in Claude Code. Two situations fall outside that event. A user interrupt doesn't fire `Stop`, so a hook meant for interrupts belongs on the `Interrupt` event. An API error fires `StopFailure` instead of `Stop`, so a hook meant for those errors belongs on `StopFailure`.